Every SQL query that a reporting tool generates is checked automatically against expected row counts, yet the developer sends all requests to the Claude API at `high` effort out of caution. Since failures are detectable, a cheaper pattern fits: run each task at a lower effort level first, and re-run only the ones that fail at higher effort. Effort is the setting that trades cost for intelligence on a given model. In Anthropic's tests, re-running failures cost about 40% less than running everything at `high`, and the pass rate was the same or slightly better, so no quality was lost. The price is latency on part of the traffic: a query that fails its row-count check waits for a second attempt. The developer confirms the saving on sampled production tasks before cutover.